**Q: mcp-server-dev plugin is installed and active. Now what?**

Run the plugin's build skill at the Claude Code prompt:

```
/mcp-server-dev:build-mcp-server
```

Claude then asks about your use case and scaffolds a Model Context Protocol (MCP) server of one of two kinds: a remote HTTP server or a local stdio server. Stdio servers run as local processes on your machine and suit tools that need direct system access or custom scripts, while HTTP is the most widely supported transport for cloud-based services. The skill comes from the official `mcp-server-dev` plugin, so anyone who hasn't installed that yet should first run `/plugin install mcp-server-dev@claude-plugins-official` in Claude Code.